Tokens from a planetarium's in-house cluster carry an issuer name that resolves only on the building's network. The developer of the show-narration tool fears having to rename the issuer and expose it publicly before the tool can call the Claude API without a key.

Workload Identity Federation does restrict issuer and JWKS (public key set) URLs: they must be `https`, on port 443, with a public DNS hostname that resolves to public IP addresses, and IP literals are not accepted. Those constraints apply only to URLs that Anthropic fetches.

With the `inline` or `explicit_url` JWKS source, Anthropic compares `issuer_url` as a string, so it may reference an internal hostname. The developer keeps the name, enters it exactly as it appears in the `iss` claim, and uploads the key set with `inline`. Choosing `explicit_url` would also allow the name, but the JWKS URL itself must then meet the constraints.